**Q: Pro subscriber here. Do I need an admin to enable Claude in Claude Academy? My employer has it off.**

You don't need an admin. On Free, Pro, and Max plans, you can use Claude in Claude Academy just by signing in with your Claude account. The questions you ask count toward your own plan's usage.

Your employer's choice doesn't affect this. Claude in Academy, the organization setting that Owners and Primary Owners manage on Team and Enterprise plans, doesn't apply when someone signs in to Claude Academy with a personal Claude account. It takes effect when you sign in with your account in that organization.